The monthly report for a warehouse inventory chatbot has two blank headings: "Who at Anthropic looked at our content?" and "How was our encryption key used?" The developer has CloudTrail and Anthropic's audit feed available and must decide which fills which.

This organization has both customer-managed encryption keys (CMEK) and Access Transparency, the feature that logs human views of covered content to the Compliance API Activity Feed. The first heading should draw on the Access Transparency feed, which is the per-access record of human reads. The second should draw on the cloud KMS audit log, here CloudTrail (Cloud Audit Logs and Azure Monitor play the same role), which independently confirms key usage patterns.

The two will not necessarily match line for line, because keys are cached briefly and a given read may produce no separate decryption entry.